The prompt generator addressed the job of writing a good prompt for Claude. Released in Anthropic's Developer Console on May 10, 2024, the tool helped a developer guide Claude to generate high-quality prompts tailored to that developer's specific tasks. The developer provided the guidance and Claude produced the prompt. Anthropic described the tool further in a prompt generator blog post.